# Worked example: separating active and archived project tag keys

An administrator at an eligible Claude Enterprise organization, where the Admin API for project tags is available in beta, wants one list of all tag keys, active and archived. A tag key is a name used in a project's `tags`. The call is `GET /v1/organizations/apps/project_tag_keys` with `include_archived=true`, since the default of `false` leaves archived keys out. It carries the required header `anthropic-beta: ce-project-tags-2026-10-09`. Suppose the response is:

```json
{
  "data": [
    {
      "id": "tkey_example2",
      "allow_any_value": false,
      "allow_on_chats_and_sessions": true,
      "archived_at": null,
      "created_at": "2026-10-20T09:00:00.000Z",
      "key": "department",
      "type": "project_tag_key"
    },
    {
      "id": "tkey_example1",
      "allow_any_value": true,
      "allow_on_chats_and_sessions": false,
      "archived_at": "2026-10-18T16:30:00.000Z",
      "created_at": "2026-10-12T11:15:00.000Z",
      "key": "team",
      "type": "project_tag_key"
    }
  ],
  "next_page": null
}
```

The endpoint sorts newest first, and the RFC 3339 `created_at` timestamps agree: `department` was created later, so it leads.

For `department`, `archived_at` is `null`, which marks an active key. Its `allow_any_value` of `false` limits projects to the key's active listed values. Were it `true`, a project could take any valid value apart from the key's archived listed values. Its `allow_on_chats_and_sessions` of `true` shows that the key is allowed on chats and sessions too.

For `team`, `archived_at` holds the RFC 3339 datetime at which it was archived. This key appears only because the request set `include_archived` to `true`. Its `allow_on_chats_and_sessions` is `false`, as it always is while a key is archived.